The rating box is the block in the top left corner of Page 1 in the initiating-coverage skill's report template, part of Anthropic's anthropics/financial-services repository. It lists six items for the company covered by the initiation report, with Market Cap and Enterprise Value given in billions of dollars:

```
Rating:             [OUTPERFORM / NEUTRAL / UNDERWEIGHT / etc.]
Price ([Date]):     $[XX.XX]
Target Price:       $[XX.XX]
52-Week Range:      $[XX.XX] - $[XX.XX]
Market Cap:         $[XX.X]B
Enterprise Value:   $[XX.X]B
```